**Q: When a tool call fails in Claude Code, can I slip Claude a hint about how to fix it?**

Yes. Have a `PostToolUseFailure` hook, which runs after a tool that started executing fails, return `additionalContext`. It is a string that Claude Code adds to Claude's context alongside the error. Put it inside `hookSpecificOutput` together with the event name:

```json
{
  "hookSpecificOutput": {
    "hookEventName": "PostToolUseFailure",
    "additionalContext": "Additional information about the failure for Claude"
  }
}
```

After a failed test command, for instance, the string could explain a setup step that your project needs first. `additionalContext` is this event's own output field, and the hook can also return the JSON output fields that are available to all Claude Code hooks.